# Code Review: A Message Request in the Anthropic SDK for Java

A developer submitted this fragment, which is meant to greet Claude through the Anthropic SDK for Java. The variable `client` is an `AnthropicClient` created earlier in the class.

```java
MessageCreateParams params = MessageCreateParams.builder()
    .maxTokens(1024L)
    .addUserMessage("Hello, Claude");
client.messages().create(params);
```

**Comment 1: the chain never ends.** `MessageCreateParams.builder()` starts a builder, an object that collects settings one call at a time. The `MessageCreateParams` itself comes from the final `.build()` call, which is missing here.

**Comment 2: no model is chosen.** Pass a constant of the `Model` class to the builder's `.model(...)` method. `Model.CLAUDE_OPUS_5_6` is one such constant.

**Comment 3: the result is discarded.** `client.messages().create(params)` accepts the `MessageCreateParams` and returns a `Message`. Assign that return value so the rest of the program can use it.

**Comment 4: imports need updating.** The revision introduces `Message` and `Model`. Both live beside `MessageCreateParams` in `com.anthropic.models.messages`.

The revised fragment:

```java
import com.anthropic.models.messages.Message;
import com.anthropic.models.messages.MessageCreateParams;
import com.anthropic.models.messages.Model;

MessageCreateParams params = MessageCreateParams.builder()
    .maxTokens(1024L)
    .addUserMessage("Hello, Claude")
    .model(Model.CLAUDE_OPUS_5_6)
    .build();
Message message = client.messages().create(params);
```

The original calls to `.maxTokens(1024L)` and `.addUserMessage("Hello, Claude")` were correct and stay as written. Building the parameters and sending them remain two separate statements: the first produces `params`, and the second turns `params` into a request.